A systems administrator at a university hosts the gateway software that Anthropic provides. She is setting up monitoring and wants a list of the routes it serves. So far she has been compiling a spreadsheet by reading access logs and noting each path that appears.

The software is the Claude apps gateway, Anthropic's self-hosted gateway, and it serves its own endpoint reference. She can request it from her deployment:

```
GET /protocol
```

The reference covers that gateway's sign-in, inference, managed settings, model discovery, and telemetry endpoints, so she can build her route list from it instead of from whatever traffic happened to be logged. The reference at `/protocol` describes the Claude apps gateway specifically. An existing or third-party gateway for Claude Code is instead built against one of the three supported API formats.